Leif runs a small toxicology group and has RNA counts from fish exposed to a pollutant and from unexposed controls. A technician has also handed him a spreadsheet of protein test results for the same two groups. He wants to know what changes with exposure.

Claude Science handles this comparison in a chat. Leif attaches either his counts or his test results and asks Claude which genes, or which pathways, differ between the exposed and control groups. With Claude Science added and the chat open on a computer, he selects the result to explore it in the gene expression viewer beside the conversation. The protein spreadsheet doesn't need a different tool: proteins are compared the same way, by attaching the data and asking Claude what differs between the groups.